**Q: What does canva-creator suggest once my campaign is finished? Will it keep pitching things I've turned down?**

The canva-creator skill in Anthropic's small-business plugin closes with one line on what the campaign now contains, then the single most relevant next step and its trigger phrase. Usually that is "is my marketing working?", which points to the `growth-pulse` skill, once posts start going out.

Up to two other offers can follow: "make the content" (`social-content-engine`) for the standing calendar, or "my ads" (`ad-manager`). Three is the maximum, and the skill never re-offers something you declined in that session.